A developer who wants Claude's help adding CKEditor 5 to a JavaScript project can look at the Plugins page of the Claude marketplace. One entry there is meant for installation, configuration and integration, and by its own description it works in any JavaScript project and handles free as well as premium CKEditor 5. This is the marketplace's CKEditor 5 plugin.